# Decision guide: configuring a run of the commerce-agents entertainment demo

Three choices determine how the entertainment demo (ACME Tickets) in anthropics/commerce-agents starts and behaves.

## Script or separate processes?

Use the script when one command is enough. `python scripts/run_demo.py entertainment` brings up the API on port 8003 with the storefront on port 3003. Add `--merchant` if you want the portal on port 3103 alongside the API instead. Add `--all` if you want both web apps sharing one API.

Start the pieces yourself if you prefer to launch each process separately. Run `npm ci` in `examples/` first, then:

```bash
uvicorn entertainment.api.main:app --app-dir examples --reload --port 8003
(cd examples/entertainment/storefront-web && npm run dev)     # :3003
(cd examples/entertainment/merchant-web && npm run dev)       # :3103
```

Both routes use the same three port numbers.

## With or without a key?

- **To chat:** supply `ANTHROPIC_API_KEY`, either in the repo-root `.env` or as an environment variable.
- **To look around only:** no key is needed for browsing the catalog or for the portal's widgets.

## Who applies a merchant change?

The portal stages a change, such as a hold release or a price move, and shows it on a preview card.

- **Default behavior:** the button on that card applies the change. Telling the agent in chat to apply it does nothing until the change has been approved on its card.
- **Chat approval:** set `MERCHANT_REQUIRE_HOST_APPROVAL=0`, and an approval typed in chat can apply the change.

If "apply the release" seems to have no effect under the default setting, approve the change on its card.